**Staging and production use different credentials for the same MCP server. Must I maintain two agent definitions?**

One is enough. Claude Managed Agents (beta) splits Model Context Protocol (MCP) setup into two steps. The agent definition names the servers to connect to, each by name and URL, and holds no secrets. Authentication comes at session creation, which references a vault, a collection of credentials that you register beforehand.

So you register one vault per set of credentials and pick the right one when each session starts. In the Python SDK:

```python
session = client.beta.sessions.create(
    agent=agent.id,
    environment_id=environment.id,
    vault_ids=[vault.id],
)
```

The same reusable agent then authenticates with staging credentials in one session and production credentials in another.